An e-commerce intern attached a presenter's photo and two shots of a water bottle, then wrote a prompt saying only that a woman holds a bottle. She asks a colleague whether the attachments speak for themselves.

They don't, according to the QuickDesign skill in the anthropics/claude-plugins-community repository. For nano-banana-2 image edits and Seedance 2.0 R2V (reference-to-video), merely attaching multiple images doesn't tell the model how to use them. Forgetting the `@ImageN` label in the prompt is on the skill's list of common mistakes. Each label is a number matching the order of the `--reference-image` flags: first is `@Image1`, second `@Image2`, third `@Image3`.

The skill says to be explicit and gives this example:

```
"@Image1 holds @Image2 / @Image3 in her right hand."
```

With the presenter passed first and the two bottle photos after, that line assigns a role to every file the intern attached.